Totals in a telecom company's weekly digest look too low. The digest counts employees who have saved directions for Claude, and its loop uses a familiar shortcut: ask for 50 records, and stop as soon as a batch arrives with fewer than 50.

That shortcut is wrong for the Compliance API's user preferences endpoint, `GET /v1/compliance/organizations/{org_uuid}/user_preferences` (beta, Claude Enterprise organizations only). A page can hold fewer results than `limit`, or even none at all, and still not be the last page. The size of the `data` array says nothing about whether more results follow.

The reliable stop signal is `next_page` being `null`, which is also the point at which `has_more` is `false`. Until then, the digest passes `next_page` back unchanged as the `page` parameter, keeps its `include_unset` and `user_ids[]` values identical, and carries on past any short or empty page.